`config` is the environment configuration attribute in the `anthropic_beta_environments` data source of the Anthropic Terraform provider. An environment's configuration is either Anthropic Cloud or self-hosted, and `config` represents these with the nested attributes `cloud` and `self_hosted`. The `cloud` block contains `networking`, the network configuration policy, and `packages`, the package manager configuration. The schema for `self_hosted` lists no attributes.